A hobbyist web developer runs a bicycle repair shop's site as hand-written pages served by Express, with no build step. She copies a getting-started example for shared customer support sessions into one page, and it breaks.

The cobrowse-sdk troubleshooting guide in the Zoom plugin for Claude explains why: Zoom CoBrowse SDK quickstarts assume Vite or a modern build pipeline, so a plain HTML/Express adaptation can break. It gives two fixes. First, load the SDK exactly as the official snippet expects, because script order matters. Second, avoid bundler-only patterns in plain HTML, such as ESM (JavaScript module) imports and `import.meta`, unless a bundler is added.

She has a choice to make. She can stay with plain HTML, match the official snippet's script order and remove those patterns, or she can add a bundler if she wants to keep them.